The Anthropic Rust SDK accepts `thread`, the request parameter for message threads, a beta (header `message-threads-2026-08-12`) in which the Claude Messages API stores a conversation for a short time. It offers no thread helper, the object that automates threads in SDKs such as Python and TypeScript. Rust code therefore sets the parameter itself: `{"type": "create"}` on the first request, then `{"type": "continue", "previous_message_id": "<previous response id>"}` on later ones.